A DevOps contractor wants to confirm that a client's laptop sends typed prompts and tool inputs from Claude Desktop on third-party (3P) to the collector. The client stores the logs in an S3 bucket, so there is no `/var/log/claude-otlp` folder to search.

The content capture check works with the OpenTelemetry Collector's S3 exporter through a temporary folder. On the device, he sends `Run this command: echo laptop1-capture-check` in a new task or Code session and approves the command if Claude asks. About ten seconds after the reply, he creates an empty folder, downloads into it the files written since he sent the prompt, and searches there:

```bash
grep -rohE '(prompt|tool_input)"[^}]*laptop1-capture-check' \
  <download-folder> | sort -u
```

He deletes the folder afterward. A `prompt` line shows that `userPrompts` is on, and a `tool_input` line shows that `toolDetails` is on. Each new check needs a new name in place of `laptop1`.